Versions 0.16.x and earlier of self-hosted Claude Managed Agents can fail to continue a session that a newer release served. When an existing session fails after you roll back to one of them, start a new session. The error on the old session tells you its fate:

- `model_request_failed_error` on every turn: the session can continue after your next upgrade.
- `unknown_error`: the session has ended and can't continue.